**I'm fairly new to Zoom development and I want to build a chatbot. My guess is that it runs on its own bot credentials and a bot token. Have I got that right?**

Yes, that matches the guidance in the team-chat skill of the partner-built Zoom plugin for Claude, found in the anthropics/knowledge-work-plugins repository. Its scopes reference says that the Chatbot feature of Zoom's Chatbot API uses bot credentials. It describes the typical setup as including two things: enabling the Chatbot feature and using the bot token.

The reference covers the Chatbot API under its own heading, apart from the Team Chat API. For the Team Chat API it lists common scopes, `chat_message:write` and `chat_channel:read`, whereas for the Chatbot API it points to the bot credentials and the bot token.